**I couldn't attend Code w/ Claude 2026 Tokyo. Did anything get recorded, or was it in-person only?**

Recordings were made, and they are available to watch after the fact. The claude.com session page for the event's agent battle describes three kinds of recorded content: keynotes, demos, and conversations with the teams behind Claude. It says this material was "Recorded at Code w/ Claude 2026 Tokyo and ready to replay." That wording names categories of content and does not list individual talks, so it doesn't confirm that every session on the Tokyo agenda has a recording.